**I thought I had to restate the topic in every follow-up because Claude forgets everything between API calls. Can a vague line like "Write another sentence" ever work?**

It works when the earlier exchange travels in the same request. You are right that the Anthropic API and Claude keep no memory between requests, but rewording the follow-up isn't necessary.

Suppose the first user message was "Define quantum computing in one sentence". Send that message, Claude's reply as an assistant message, and the new user message "Write another sentence" to Claude together in one request. Claude then understands the follow-up as a request to expand on the quantum computing definition, because it has the complete conversation context. Sent alone, the same words give Claude nothing to refer to.